**Q: Now that we've moved to message threads on the Claude API, I can delete our `cache_control` settings, right? The server already has the conversation.**

No, keep them. Message threads (beta, flag `message-threads-2026-08-12`) store the conversation on the server so you don't resend it, but they don't cache the prompt for you. Prompt caching is what saves the model from reprocessing the same prefix, and you get it by putting `cache_control` on every request, including those that continue a thread. The top-level form works, as in this Python request:

```python
later = {
    "messages": [new_message],
    "cache_control": {"type": "ephemeral"},
    "thread": {"type": "continue", "previous_message_id": previous.id},
}
```

Add your model and `max_tokens` as usual. `previous` is the response to the last call.